**Four questions a security reviewer asks about MCP tunnels on Claude Platform**

MCP tunnels, in research preview, link a Claude Platform workspace to private Model Context Protocol (MCP) servers. Two components run in your network: cloudflared, Cloudflare's tunnel connector, and Anthropic's proxy, which routes each request to the right server.

*Can Cloudflare read our tool calls?*
No. Cloudflare supplies the outbound transport but cannot read MCP request or response payloads. It does receive four pieces of connection metadata: the egress IP address of the machine that runs cloudflared, a fingerprint of that cloudflared host, the timing and byte-volume of connections, and the `*.tunnel.anthropic.com` subdomain assigned to your tunnel. Cloudflare is a subprocessor for this research preview, and its agreement with Anthropic restricts what it may do with that telemetry.

*What does Anthropic take on?*
Anthropic has three duties. It controls access to the tunnel, it validates your certificate authority (CA) certificate before connecting to your proxy, and it ensures that Claude sends requests only to tunnels your organization owns.

*Which leak would expose payloads?*
The dangerous combination is the tunnel token together with one of your TLS private keys. Someone holding both could pose as your proxy and read MCP request payloads, so each one is a high-value secret.

*Does the tunnel log Claude in to our MCP server?*
It does not. The tunnel delivers encrypted traffic and presents no credential to the server, whether the caller is Claude Managed Agents or the Messages API. A server that demands OAuth or a bearer token needs that credential supplied separately, as with any other MCP server. In the Messages API, the MCP connector's `authorization_token` option in `mcp_servers` carries it.